Building a desktop assistant for a design studio, a developer has the client ask every connected server for its list of prompts. One server answers with the code -32601, and he suspects a bug in his request.

The request is well formed. In the Model Context Protocol (MCP) specification version 2026-07-28, `prompts/list` is gated behind the server's `prompts` capability, meaning the server must advertise that feature for the method to be available. When a client calls `prompts/list` on a server that did not advertise `prompts`, the server returns `MethodNotFoundError`, whose code is -32601:

```json
{
  "code": -32601,
  "message": "Prompts not supported",
  "data": {
    "reason": "Server does not support the prompts capability"
  }
}
```

His client can read this reply as a sign that the server does not offer prompts.